**A code reviewer flagged `new Anthropic()` in my TypeScript service as a bug, saying it has no credentials. Is the `apiKey` option required?**

It isn't required. By default, the Anthropic TypeScript SDK takes the Claude API key from the `ANTHROPIC_API_KEY` environment variable, so an empty constructor works when that variable is set. These two ways of creating the client use the same key:

```typescript
const explicitClient = new Anthropic({
  apiKey: process.env["ANTHROPIC_API_KEY"]
});

const defaultClient = new Anthropic();
```

The first form spells out what the SDK already does, and the second omits it. Your reviewer may prefer the explicit version for readability, but leaving out `apiKey` is valid usage.